**I shipped a cost fix to one service, but Claude's analytics reports barely moved. All our projects share one API key. Related?**

It may well be. Usage and Cost Analytics reports cover the whole organization, including Claude Code and Console use, and a key shared across projects blends their traffic. Per-project reads become unattributable, and that includes confirming savings after a change: the numbers can't tell you whether your fix worked. Check that the measured footprint plausibly matches the code you audited, meaning the same models and a believable order of magnitude. On a mismatch, reconcile against an estimate from the code and give each project its own key or workspace so that it can be measured.